**Since the algorithmic-art skill tells Claude to avoid redundancy, I assume nothing in the philosophy should be said twice. Correct?**

Not quite. The rule against redundancy in Anthropic's `algorithmic-art` skill (`anthropics/skills`) applies to algorithmic aspects, but craftsmanship is meant to be repeated. The skill says the philosophy, the written movement that guides the p5.js code, must stress multiple times that the final algorithm should appear as though it took countless hours to develop, was refined with care, and comes from someone at the absolute top of their field. It calls this framing essential.

It also supplies phrases to repeat: "meticulously crafted algorithm," "the product of deep computational expertise," "painstaking optimization," and "master-level implementation."